**Q: The feature I want Claude to build touches an API server and a web client, kept in different repos with different tokens. Can one Managed Agents session handle that in Go?**

One session can mount both. Build a slice with an `OfGitHubRepository` element for each repository. Every element has its own mount path and its own `AuthorizationToken` field, so the tokens are set per repository:

```go
resources := []anthropic.BetaSessionNewParamsResourceUnion{
    {OfGitHubRepository: &anthropic.BetaManagedAgentsGitHubRepositoryResourceParams{
        URL:                "https://github.com/org/frontend",
        MountPath:          anthropic.String("/workspace/frontend"),
        AuthorizationToken: frontendToken,
    }},
    {OfGitHubRepository: &anthropic.BetaManagedAgentsGitHubRepositoryResourceParams{
        URL:                "https://github.com/org/backend",
        MountPath:          anthropic.String("/workspace/backend"),
        AuthorizationToken: backendToken,
    }},
}
```

Here `frontendToken` and `backendToken` are your own string variables. Assign the slice to `Resources` in `anthropic.BetaSessionNewParams` and pass that to `client.Beta.Sessions.New`, the beta call that creates a Claude Managed Agents session.